**The Two Components of Broken Link Checker, Compared**

The Claude marketplace lists a plugin named Broken Link Checker, which locates broken links and missing images, either on one page or throughout a website, and returns a short list of repairs. Under "What's included," its listing names two components and describes them in different ways.

| Component | What the listing states |
|---|---|
| Pagespool for Broken Links | It connects to api.pagespool.com. |
| broken-link-checker | It is for use before checking a website or a page. |

Pagespool for Broken Links is described by its connection. The listing gives one address for it, api.pagespool.com.

The broken-link-checker component is described by its timing and its subject. Its place is ahead of a check, and the checks in question are those for broken links, dead links, 404 errors or missing images. Like the plugin as a whole, it applies both to a website and to an individual page.

Several sample situations accompany the description of broken-link-checker. A move is one, and a relaunch is another. The remaining cases start with a report of dead links, which may have come from a visitor or from a search tool.